Get Connector Request Block, the Claude API endpoint that retrieves an organization's block on one directory connector, accepts two kinds of credential. The first is an Admin API key with the `read:connectors` or `read:org_audit` scope. The second is a Compliance Access Key with the `read:compliance_org_data` scope, which is accepted only while the Compliance API is enabled. The endpoint is part of the beta Connectors API for Claude Enterprise organizations, and it is unavailable to Claude Platform (Claude Console) organizations and organizations with HIPAA readiness enabled.